A teacher asking for a quick check in ELA, science or social studies is meant to get Claude's ordinary help, with no mention of any skill that was set aside. A teacher asking about arithmetic, fractions, ratio and proportion, geometry, algebra, functions, statistics and probability, calculus or a CCSS-M code is in scope for a math Check for Understanding. Where the subject can't be determined, the question is raised in the clarifying step, Step 1. These subject rules belong to Anthropic's `k12-check-for-understanding` skill.